Datadog Agent Observability brings AI builders into the platform that SRE (site reliability engineering) and DevOps teams already use. Datadog presents this on the Claude Marketplace under the heading "Keep AI systems reliable without adding another silo". The company's claim is that the people who build AI systems and the SRE and DevOps teams can share one platform, so reliability work on AI does not need a separate one.